A museum's communications lead, Gabriel, keeps getting questions from curators that he can't answer well. They want to know what generative AI tools can actually do, and not only with written text. He has completed the Claude Academy course "Introduction to Claude Cowork", but he wants a broader picture than one product.

Among the learning paths that the Cowork course recommends, "AI Capabilities and Limitations" fits best. It gives a deeper survey of what generative AI tools can do across modalities and surfaces. Modalities are the kinds of content a tool works with, and surfaces are the places where a person uses it. Gabriel's question is about the range of what these tools can do, so this survey is the path for him to take next.